**Retiring the keyword rules for hotel reviews**

For years, a hotel group's dashboard has condensed guest reviews with hand-written keyword rules. Managers now also want to ask questions about the reviews and get draft replies, and the developer must explain what kind of software could handle that.

The answer is a large language model (LLM): an AI language model with many parameters, trained on vast amounts of text data. LLMs can generate human-like text, answer questions, summarize information and more, which covers the managers' requests.

Claude, the AI assistant built by Anthropic, is based on an LLM that has been fine-tuned (trained further on additional data) and trained using RLHF, reinforcement learning from human feedback. The developer can send review text to the Claude API with a prompt for a summary, an answer or a reply.